**I'm building a comparison deck in Claude Cowork. Why bother including our own positioning doc when the subject is the competitor, and which of their materials should I use?**

Each set of sources does a different job. Your positioning doc anchors the comparison, so the "where we win" rows come out in your language and don't borrow the competitor's framing. On their side, use public materials such as pricing pages and datasheets. Prospects see those same documents, so a deck that compares against them stays defensible when a salesperson shows it to a customer. Put your positioning doc and the competitor's pricing page and datasheet in the folder that Claude reads from.